An IT operations lead at a state transportation agency already runs a monitoring stack and wants usage data from staff's Claude apps to land in it. In Claude for Government, the setting for this is **Telemetry endpoint**, on the **Config** page of the admin portal. It takes the base address of the agency's own OpenTelemetry collector and applies to all products:

```
https://otel-collector.example.gov:4318
```

She enters only the base address, because each product adds its own paths. The field is empty by default, and an empty field turns telemetry off. The products send OTLP over HTTP, not gRPC, so a collector that listens only for gRPC does not fit. The data also travels directly from members' devices, which means the collector must be reachable from the networks those members work on.